**From a sentence of text to a Managed Agents request body**

An instruction for an agent is nested in three layers before it is sent over raw HTTP to a session in the Claude Managed Agents beta (`anthropic-beta: managed-agents-2026-04-01`). The sentence goes into a text block, the block goes into an event's `content` array, and the event goes into the top-level `events` array:

```json
{
  "events": [
    {
      "type": "user.message",
      "content": [{ "type": "text", "text": "Review the auth module for security issues" }]
    }
  ]
}
```

This body is POSTed to `/v1/sessions/$SESSION_ID/events`. The middle layer is an event whose type is `user.message`.